A marketing analyst at a software firm already has a script that gathers results after Zoom meetings. Her team has just run a product launch as a webinar, and she wonders whether she must learn a new set of calls to get the same figures.

She does not need to learn much. The Meetings reference in the Zoom plugin for Claude shows that the webinar reports of the Zoom Meetings API mirror the meeting reports, with `webinars/{webinarId}` in place of `meetings/{meetingId}`:

```
GET /report/webinars/{webinarId}               reportWebinarDetails
GET /report/webinars/{webinarId}/participants  reportWebinarParticipants
GET /report/webinars/{webinarId}/polls         reportWebinarPolls
GET /report/webinars/{webinarId}/qa            reportWebinarQA
GET /report/webinars/{webinarId}/survey        reportWebinarSurvey
```

The first path gets the webinar detail report, and the subpaths cover participants, polls, Q&A and the survey. Each name on the right is an operation ID, and the base URL is `https://api.zoom.us/v2`.